A real-estate listing tool has an onboarding script that registers each brokerage's own storage bucket. For one brokerage the call fails with `grant_required`. A developer notices that the request includes the brokerage's user profile ID and considers removing that ID to see whether the call goes through.

The listing tool's company offers Enterprise Frontier Safeguards (EFS) to its customers on Claude Platform. The `grant_required` error can appear when such a platform registers a customer's bucket with that customer's user profile ID. The fix is to contact the Anthropic account team.

Removing the ID is ruled out: the registration must not be retried without the user profile ID. The developer changes the onboarding script so that `grant_required` halts this brokerage's registration and alerts the person who works with the account team.